**I noticed bedrock-runtime handles the newer Mythos releases for Resumable Messages. The original Claude Mythos 5 must be covered there as well, yes?**

No, support for newer versions doesn't carry back. Amazon Bedrock (bedrock-runtime) lists Claude Mythos 5.2 and Claude Mythos 5.1 for the Resumable Messages beta, and Claude Mythos 5 isn't among its models. Claude Platform on AWS leaves it out too.

Of the three AWS options, only Amazon Bedrock lists Claude Mythos 5 for pausing a long turn and continuing it with a resumption token. Send those requests to the Messages API on Amazon Bedrock, and note that the beta isn't available in AWS GovCloud.